**Limiting Safety Case reviewers to a region or workspace**

*We run several workspaces across regions on Claude Platform on AWS. Can each team lead review only the Safety Cases from their own workspace?*

The IAM actions can't be narrowed that way. The Safety Cases API, used to review messages that automated safety monitoring flagged, is governed by four account-scoped actions: `RevealAccountComplianceReviewCases`, `RevealAccountComplianceReviewNotices`, `RevealAccountComplianceReviewItem`, and `RespondToAccountComplianceReviewCase`. Their statements use `Resource: "*"`, and they cannot be restricted to the cases of a single workspace or a single region.

A team lead who receives one of these actions holds it organization-wide. Grant them only to principals you trust with all of your organization's Safety Cases and flagged messages.